**Q: I tried `composer require anthropics/anthropic-sdk-php`, copying the name from the GitHub URL. Is that the right package name?**

That string is the GitHub repository, not the Composer package. The Anthropic PHP SDK has two names to keep apart:

- **Packagist package:** `anthropic-ai/sdk`, listed at https://packagist.org/packages/anthropic-ai/sdk
- **Source repository:** `anthropics/anthropic-sdk-php`, at https://github.com/anthropics/anthropic-sdk-php

Install it with the Packagist name:

```bash
composer require "anthropic-ai/sdk" "guzzlehttp/guzzle:^7"
```

The command also adds Guzzle. The SDK discovers any installed PSR-18 HTTP client automatically, and Guzzle is the recommended one because the SDK configures it for streaming without additional setup. The library gives applications on PHP 8.1.0 or higher access to the Claude API.